The Claude 4 Invite Sweepstakes, Anthropic's 2025 referral promotion for Claude.ai users, offered a subscription as its prize. Each winner was awarded four months of the Claude Max 5x Plan, with an approximate value of $400. The rules limited prizes to one per person and did not permit a winner to substitute the prize or transfer it to someone else.